After a weekend release, a library catalogue team's search tool began returning a bare list of books instead of a wrapped object. Newer apps display the results, but one branch's older app now reports errors.

This is the asymmetric case in Model Context Protocol (MCP) proposal SEP-2106 (Final, created 2026-01-06). A post-SEP server is compatible with a pre-SEP client only when its `structuredContent`, the machine-readable part of a tool result, is a JSON object. Old clients may reject an array or a primitive such as `42`. They may also fail to validate an `inputSchema` containing keywords beyond `type`, `properties` and `required`, for example the composition keyword `oneOf`.

The team should check both the result and the input schema. Returning an object stays compatible with the old client. If they keep the array, the server MUST also emit a `TextContent` block holding the serialized JSON as a fallback.